Kwame, a museum education manager, clicks the preview of the Excel dashboard that the Claude app just generated and feels let down. It looks plainer than what he asked for, and he begins drafting a complaint about missing formatting.

He should look at the real file first. File previews in the Claude chat show the basic structure of generated Excel and PowerPoint files but miss details. The Excel dashboard's working formulas, conditional formatting with color scales, frozen header rows for easy navigation and carefully selected typography do not appear in previews. Kwame should download both the workbook and the presentation and open them to see the full quality. The downloaded files are also where he can continue editing with complete fidelity.